When a production system has one dataset and must turn it into several related documents, the traditional route involves multiple tools and manual coordination between them. Claude Skills offer another route: run one Skill after another in an automated workflow, such as Excel analysis followed by a PowerPoint summary and a PDF report. The Claude Cookbook notebook on financial applications, published October 15, 2025, calls this chaining of Skills the pipeline pattern and treats it as essential for such systems.